**Q: Can I slow ClaudeBot down without banning it outright?**

You can limit its activity with Crawl-delay. This is a non-standard extension to robots.txt, and Anthropic supports it for limiting how much its bots crawl. Name the bot in a `User-agent` line, then follow it with the delay:

```
User-agent: ClaudeBot
Crawl-delay: 1
```

ClaudeBot is the Anthropic robot that collects web content which could contribute to model training. Anthropic describes its practice as respecting Crawl-delay where appropriate, as part of keeping its crawling from being disruptive. The directive limits crawling and is not a block. Shutting a bot out of the entire site takes a `Disallow: /` rule instead.